Snowflake's text-to-SQL result with Claude is reported in Anthropic's customer case study on the company: greater than 90% accuracy on complex text-to-SQL tasks. Text-to-SQL means converting a natural language query into SQL. The figure rests on internal benchmarks. The case study does not attach the number to a particular model version, although Claude 3.5 Sonnet is the model a Snowflake product marketing lead praises in it.